**Old time readings stay, the new one goes last**

After several turns of a Claude API conversation, the history may hold a series of outdated time readings at the ends of user messages. They should remain as originally sent, with only the newest user message gaining a current one. This pattern is the in-message form of the elapsed-time clock, and it is the second choice. Where the model supports it, the better option is a separate new message, namely a mid-conversation system message.